Rosa buys parts for a furniture workshop, and her nephew built her a price checker on the Claude Messages API that reads web pages by link. She only cares about two suppliers, so he has been screening links in his own code before sending them.

The `web_fetch_20250910` tool has domain lists built in. The `allowed_domains` field is a list of domains to allow fetching from, and `blocked_domains` is a list of domains to block fetching from. Both are optional arrays of strings. For two known suppliers, the allow list matches the need, and it goes on the tool's entry in the `tools` array:

```json
{
  "type": "web_fetch_20250910",
  "name": "web_fetch",
  "allowed_domains": ["example.com", "example.org"]
}
```

If Rosa's aim were to shut out particular sites, her nephew would name them in `blocked_domains`.